# Lindy and the Search for a Default Model

Lindy is an AI-powered automation platform and a Claude Platform customer. Businesses use it to create AI agents that work alongside human teams and take over repetitive tasks, so that people can spend their time on strategic and creative work.

Luiz Scheidegger, Head of Engineering at Lindy, described the company's aim in Anthropic's case study of Lindy: "The vision has always been to build an AI employee that provides both maximum capability and maximum ease of use." That aim set the requirements for the underlying model. Lindy needed one that could power agents able to handle ambiguous tasks, make complex tool calls and communicate naturally, while keeping the reliability that enterprise customers demand.

After extensive evaluation, Lindy chose Claude as its default model, meaning the model its agents use unless a customer selects another. The version named in the case study is Claude Sonnet 3.5. Scheidegger's explanation rested on Lindy's own testing: "Claude models simply performed better in our evals and use cases." He named two advantages. The Claude models were better able to navigate ambiguity in large context windows, and they made better tool calls in complex workflows such as calendar management and natural language conditions.

The case study also reports what happened to Lindy's business afterward. Since implementing Claude Sonnet 3.5 as the default model for its agents, Lindy achieved 10x customer growth. That figure describes growth in Lindy's customers, and it is separate from the productivity results reported for teams that use the agents.